The support bot for a bicycle shop reads one global prompt from configuration, and tickets can stay open for weeks. The developer wants to ship a revised prompt and tool list, and wonders whether old tickets should get the new version or be pinned to whatever they started with.

On the Claude API, neither is right. Preserved thinking ties each `thinking` block to the conversation before it, and a prefix check verifies on replay that this history is unchanged. A ticket's newest thinking was produced after the `system` and `tools` of its last successful request. Sending the new version changes that history, and going back to an earlier version makes that thinking invalid as well.

The developer should store, per ticket, the `system` and `tools` of the last successful request and keep sending exactly those. The revised prompt and tools go to new tickets only.